Who has to approve a given contract issue is answered with a person or a role, never with a label like "legal leadership," under the rules Anthropic wrote for its commercial-legal plugin. The name comes from the escalation matrix, the table of approvers kept in `~/.claude/plugins/config/claude-for-legal/commercial-legal/CLAUDE.md`. Gaps in that table are reported openly: Claude is to state that the matrix doesn't cover the situation and suggest asking the general counsel (GC) who owns it. These instructions belong to the escalation-flagger skill in the claude-for-legal repository.